Application Default Credentials supply the identity for the Anthropic Terraform provider on Claude Models on Google Cloud (Anthropic managed), the platform selected by `platform = "google_cloud"`. Having them available isn't sufficient alone: the account they represent must hold an IAM role on the Google Cloud project, the one named in `google_cloud_project`. Resources that act on the whole organization need `roles/claude.admin` specifically.